`/new-sdk-app`, the command in the Agent SDK Development Plugin (anthropics/claude-plugins-official) that creates a Claude Agent SDK application, has Claude include useful resources in the getting-started guide it gives after setup is complete and verified. The guide links to the TypeScript SDK reference at https://docs.claude.com/en/api/agent-sdk/typescript and the Python SDK reference at https://docs.claude.com/en/api/agent-sdk/python. It also explains four key concepts: system prompts, permissions, tools and MCP servers.